**An exception about the JSON library after an upgrade**

Nadia supports an older Java application at a shipping broker, where the JSON library version is fixed by other components. After updating Anthropic's client from 0.6.0 to 0.9.0, she gets an exception that complains about that library's version.

This is deliberate behavior of the Anthropic Java SDK regarding Jackson, the Java JSON library. Version 0.7.0 (2025-03-06) began detecting binary-incompatible Jackson versions. Version 0.9.0 (2025-03-25) made the client throw on an incompatible Jackson version. That same 0.9.0 release also added support for a lower Jackson version.

Nadia reads the exception as a sign of a version mismatch, checks which Jackson version her application actually loads, and changes it to one the SDK is compatible with. Her jump also crosses 0.8.0, which moved classes into subpackages and shortened names.